**What `tools/list` must return in MCP**

`tools/list` is the Model Context Protocol (MCP) request that asks a server for its tools. In version 2026-07-28, a server that has declared the `tools` capability MUST answer with the set of tools currently available to the requesting client. The set MAY be empty, and it MAY change over time. It MUST NOT vary per connection, and it MUST NOT change as a side effect of other requests on the connection. Variation based on the authorization presented on the request is permitted.